An author can force-push a branch, reset the count of required approvers and get the changes reviewed anew, repeating this until a run comes back clean. Even the hard gate leaves this open. An ordinary later push gives no such route, because it never reduces the number of people that an earlier review required. This is how approval counts behave in the pull request review crew, the quickstart at `pr-review-crew/` in anthropics/claude-quickstarts.